To attribute a request to a particular end customer on Claude Models on Google Cloud (Anthropic managed) or on Claude Platform on AWS, send the ID of that customer's user profile in a request header. Both platforms use the same header name, `anthropic-user-profile-id`, and the SDK fills it from its user profile argument. Amazon Bedrock is different: it doesn't read that header and takes the ID in the request body.